Code written for the Claude 4 generation may name a model that no longer answers on the Claude API or other Anthropic-operated platforms. June 15, 2026 ended service for two models deprecated on April 14, 2026: `claude-sonnet-4-20250514` and `claude-opus-4-20250514`. August 5, 2026 was the retirement date, after deprecation on June 5, 2026, of `claude-opus-4-1-20250805`. November 30, 2026, following deprecation on September 30, 2026, retired `claude-sonnet-4-5-20250929`.